# Review of a Claude Desktop (3P) managed configuration

An administrator submitted this configuration for Claude Desktop on a third-party (3P) deployment, where some devices run older versions:

```json
{
  "quickEntryDefaultShortcut": false,
  "workspaceVmDiskSizeGB": 5,
  "builtinToolPolicy": { "Write": "ask", "Edit": "ask", "Bash(curl *)": "ask" },
  "disabledBuiltinTools": [{ "tool": "WebSearch", "surfaces": ["code"] }]
}
```

**Shortcut.** To give Quick Entry no shortcut, use the string `off`. Claude ignores `false` as if the key were unset. The other accepted values are `double-tap-option` (macOS only) and case-sensitive combinations of `Ctrl`, `Cmd` or `Super` with `Alt` or `Shift` plus one key, excluding `Insert`, `Capslock` and `F5`. Other apps lose that combination while Claude runs.

**Disk.** The disk for Claude's working files ranges from 10 to 100 GB, so 5 is out of range, and lowering the value would not shrink existing disks anyway. Versions before 19.28495.0 know this key (since 19.9903.0) as `coworkVmDiskSizeGB`, a name that later versions also read.

**Approvals.** With `ask` on `Write` and `Edit`, shell commands other than `curl` can still change files unprompted. The `curl` rule is also fragile: older versions drop it, and Claude Code managed settings usually win over it without `parentSettingsBehavior: merge`. The plain name `Bash` still applies in that case. Scheduled tasks in the Claude tab skip unapproved calls after two hours.

**Surfaces.** `WebSearch` may have `surfaces`, as may `WebFetch`, but no other tool. Here every entry has them, so older versions would turn every tool off. Adding the plain entry `mcp__none__none` prevents that, though those versions then leave `WebSearch` on.

```json
{
  "quickEntryDefaultShortcut": "off",
  "coworkVmDiskSizeGB": 10,
  "builtinToolPolicy": { "Write": "ask", "Edit": "ask", "Bash": "ask" },
  "disabledBuiltinTools": [
    { "tool": "WebSearch", "surfaces": ["code"] },
    { "tool": "mcp__none__none" }
  ]
}
```